**Reading the text of an earlier memory snapshot**

A developer who needs to see what a memory said at an earlier point has to fetch that snapshot individually. In Claude Managed Agents memory stores (beta), which persist agent information between sessions, such snapshots are called memory versions. Fetching one by ID yields everything the list response shows for it plus the complete `content`. The Python SDK method for this is `memory_versions.retrieve`, where `version_id` comes from the version list and `store` is the owning memory store:

```python
version = client.beta.memory_stores.memory_versions.retrieve(
    version_id,
    memory_store_id=store.id,
)
print(version.content)
```